**Can a self-hosted session bypass the proxy or read the runner's secret?**

A Claude Code session on a self-hosted runner can call the Anthropic API directly if the runner's egress rule, which sets what the session can reach, permits that connection. The session can also read the secret that its runner was started with. Putting a proxy in front of the sessions prevents neither: both are stated limits of the self-hosted Agent Proxy, which is in public beta. Plan for these two paths before you move sessions behind it.